# Worked example: reading one issuer record

A call to the Claude API endpoint `GET /v1/organizations/federation_issuers`, made with an OAuth access token that has the `org:admin` scope (Admin API keys are not accepted), returns `FederationIssuer` objects in its `data` array. The sample record below uses placeholder values for several fields.

```json
{
  "id": "fdis_01SDCCSbTxrXDpWc1phhtcfK",
  "archived_at": "2019-12-27T18:11:19.117Z",
  "archived_by_actor_id": "archived_by_actor_id",
  "check_jti": true,
  "created_at": "2024-10-30T23:58:27.427722Z",
  "created_by_actor_id": "created_by_actor_id",
  "issuer_url": "https://token.actions.githubusercontent.com",
  "jwks": {
    "type": "discovery",
    "ca_cert_pem": "ca_cert_pem",
    "discovery_base": "discovery_base"
  },
  "jwks_polling_disabled_at": "2019-12-27T18:11:19.117Z",
  "max_jwt_lifetime_seconds": 0,
  "name": "github-actions",
  "poll_status": {
    "consecutive_failures": 0,
    "last_fetched_at": "2019-12-27T18:11:19.117Z",
    "next_poll_at": "2019-12-27T18:11:19.117Z"
  },
  "type": "federation_issuer",
  "updated_at": "2024-10-30T23:58:27.427722Z",
  "updated_by_actor_id": "updated_by_actor_id"
}
```

Start with identity. The object's `type` reads `"federation_issuer"` and its `id` opens with `fdis_`. Its `name` is `github-actions`, paired with the `issuer_url` `https://token.actions.githubusercontent.com`.

Move next to the nested `jwks` object. Its own `type` is `"discovery"`, which is distinct from the top-level `type`, and it holds `ca_cert_pem` and `discovery_base`. Three further fields sit at the top level of the issuer rather than inside `jwks`: `check_jti` (true here), `max_jwt_lifetime_seconds` (0 here) and `jwks_polling_disabled_at` (a timestamp here).

The second nested object is `poll_status`. It contains a number, `consecutive_failures`, and two timestamps, `last_fetched_at` and `next_poll_at`.

Six fields remain, and they form timestamp and actor pairs. Creation appears as `created_at` and `created_by_actor_id`, updating as `updated_at` and `updated_by_actor_id`, and archiving as `archived_at` and `archived_by_actor_id`.